**`add_results([*first_results, *late_results])` in a Claude async tool loop**

`add_results([*first_results, *late_results])` is the last line of a pass that answers tool calls in Anthropic's Python example of async tools on the Claude Messages API.

```python
add_response(response.content)
add_results([*first_results, *late_results])
```

`first_results` holds the answers to the calls in Claude's current response. `late_results` holds the final results of earlier background calls that are now ready. Both lists go into one `user` message, with the first results placed ahead of the late ones.